If you want SDK retries after a refusal with Claude Opus 5.6, Sonnet 5.6, Fable 5.2, or Mythos 5.2 on Bedrock, the option that lists them is Amazon Bedrock (bedrock-runtime). For Claude Mythos 5 it's the reverse: of the two, only Amazon Bedrock lists it. Either one works for Claude Haiku 5.5, Sonnet 5.5, Opus 5, Opus 5.5, Fable 5, Fable 5.1, and Mythos 5.1. These lists describe client-side fallback, SDK middleware in beta on the Messages API.